**Q: Just checking: in the 3-statement-model skill, inventory is the only thing separating the Quick Ratio from the Current Ratio?**

A: That's right. The 3-statement-model skill in Anthropic's anthropics/financial-services repository defines two liquidity ratios, and both divide by Current Liabilities. The Current Ratio is Current Assets / Current Liabilities and measures short-term liquidity. The Quick Ratio is (Current Assets - Inventory) / Current Liabilities and measures immediate liquidity. Subtracting Inventory from the numerator is the single difference between the two formulas. As with the skill's other credit metrics, Claude is told to display them on the Balance Sheet tab only if the user prompts for credit analysis or the template explicitly requires it.